The data-visualization skill, included in the Data Analyst plugin of Anthropic's anthropics/knowledge-work-plugins repository, gives chart choices for maps, flows and networks. Geographic patterns are best shown on a choropleth map, with a bubble map or hex map as alternatives. A flow or process calls for a Sankey diagram, and a funnel chart is the alternative for sequential stages. A relationship network is drawn as a network graph, or alternatively as a chord diagram.